Chatting, triggering and editing are three kinds of access that different people can hold on the same agent. One teammate may be limited to talking with it, another may be allowed to set it running, and another may be able to change it. Eric Liu, a product manager at Notion, gave these examples when he told Anthropic about the permissions on Claude agents in Notion, which are built on Claude Managed Agents.